**Q: I maintain Claude Code Action and just picked up a PR from someone outside the project. Its workflows are sitting there waiting. What should I do before I let them run?**

Review the changes first, including any to workflow files and test scripts. That is step one in the contributing guide for anthropics/claude-code-action, in the part written for pull requests from forks whose author does not have write access.

After the review, select **Approve and run**. That selection starts every waiting workflow, which is why the review comes before it. The approval may not last for the life of the pull request, since new commits can need a new approval. The guide's third step is to check the result of the runs.